# How to review a Claude Code plugin manifest before a release

These four checks on a Claude Code plugin's manifest, `plugin.json`, follow the plugin-dev plugin's manifest reference.

**Step 1: Match the name against the pattern.**

```javascript
/^[a-z][a-z0-9]*(-[a-z0-9]+)*$/
```

Names like `git-workflow-automation`, `code-review` and `api-tester` pass. `test-`, `-git-workflow`, `code_review` and `API Tester` fail.

**Step 2: Confirm that the version reflects the change.** In the semantic `version` string, MAJOR.MINOR.PATCH, backward-compatible bug fixes belong to PATCH, new backward-compatible functionality belongs to MINOR, and incompatible API changes or breaking changes belong to MAJOR. A value of `"0.1.0"` signals initial development, and `"1.0.0"` signals the first stable release.

**Step 3: Read the description.** This string should briefly explain purpose and functionality in the recommended 50-200 characters, remaining under 200 for marketplace display. Look for active voice, key features or benefits, and a focus on what the plugin does instead of how. The reference approves "Generates comprehensive test suites from code analysis and coverage reports" and rejects "A plugin that helps you do testing stuff".

**Step 4: Verify the license string.** It should be an SPDX identifier, the format whose full list is at https://spdx.org/licenses/. Multiple licenses are written like `"(MIT OR Apache-2.0)"`. Among the common values, `"MIT"` is a popular permissive choice, `"ISC"` is permissive and similar to MIT, `"BSD-3-Clause"` is permissive, and `"Apache-2.0"` is permissive with a patent grant. `"GPL-3.0"` is copyleft, while `"UNLICENSED"` means proprietary and not open source.